**Which figures belong at the top of a write-up after replaying a sample of Claude API conversations to test preserved thinking?**

Two of them. On preserved-thinking models such as Claude Fable 5.2, Opus 5.5+ and Sonnet 5.5+, a thinking block becomes invalid when the `system` prompt, the `tools` or an earlier message changes after it was produced. The first figure is the share of conversations in the sample that have a first break, and it serves as the baseline for the migration. The second is the first-break turn of each broken conversation, which `drop_block_probe.py` reports as `first_break_turn`. Compare that turn against your harness code, meaning the code that assembles each request, to find the edit that invalidated the reasoning. The share sizes the problem, and the turn tells you where to look.